A volunteer-shift scheduler for a food festival has Claude solve small puzzles about who can cover which stall. On `claude-opus-5-6` the responses to hard puzzles include reasoning blocks. A second deployment, on a Claude 4.6 or later model that has thinking off by default, never returns any.

The default differs by model. `claude-opus-5-6` has thinking on by default, so it needs no extra field. To use thinking on a Claude 4.6 or later model that has it off by default, the Claude Messages API request sends `thinking: {"type": "adaptive"}`. In Python, with `model_id` holding that model's ID:

```python
message = anthropic.Anthropic().messages.create(
    model=model_id,
    max_tokens=1024,
    thinking={"type": "adaptive"},
    messages=[{"role": "user", "content": "Ana is free before noon, Ben after 11. Who covers 10 to 11?"}],
)
```

Thinking tokens count toward `max_tokens` and are billed as output.